The 2026 State of AI Agents Report found that coding led AI adoption. According to its survey of over 500 technical leaders, run by Anthropic with the research firm Material, nearly 90% of organizations used AI to assist with development, and 86% deployed agents for production code. Anthropic published these results in an article on December 9, 2025.